**Q: I've run several enterprise deployments. How does Thomson Reuters' CTO think governance affects the pace of a Cowork rollout, and what does he count as a gain?**

Joel Hron, CTO of Thomson Reuters, argued that governance speeds a rollout of Cowork, Anthropic's agentic product for non-technical knowledge work. Advising other large enterprises in an interview with Anthropic, he said, "Clear guardrails, approved connectors, and explicit expectations around human validation allow you to move faster, not slower." On results, he recommended measuring value beyond time savings. His reason was that "some of the most important gains come from enabling higher-quality work and new workflows that were previously impractical."